**Does fast mode on Claude Managed Agents cost the same as normal, and can I turn it on for whatever model my agent already uses?**

No on both counts. Fast mode is billed at premium pricing, and the agent's model must be one that supports fast mode on Claude Managed Agents, which is in beta. Check that first. With a supported model, the switch is the `speed` field inside the object form of `model`, placed next to `id`. This Python example uses `claude-opus-5-5`:

```python
agent = client.beta.agents.create(
    name="Coding Assistant",
    model={"id": "claude-opus-5-5", "speed": "fast"},
    system="You are a helpful coding agent.",
)
```

A bare model ID string has no place for `speed`, so use the object.